Customers of a game server host can type "raise the player limit to 40" and have an assistant change the configuration file for them. The assistant was built on Claude Haiku 3.5 with the text editor tool, and its handler has a branch for `undo_edit`, which powers a "revert that" request.

Moving to Claude Haiku 5.5 changes both the tool and that branch. Code that uses the text editor tool and comes from Claude Haiku 3.5 or Claude Haiku 3 should switch to version `text_editor_20250728`, whose tool name is `str_replace_based_edit_tool`. This version has no `undo_edit` command.

The developer updates the version and the tool name in the Messages API request, updates any handler code that matches on the tool's name, and removes the `undo_edit` branch. Reverting a change becomes the host application's job, for instance by saving a copy of the file before each edit.